Three things must go right, in order, before a vulnerability is fixed. A team has to understand what is actually exploitable, then decide which issues need immediate attention, and finally resolve them. A claude.com case study presents this sequence and describes a company that automates all of it, with Claude acting as the reasoning layer at every step of an end-to-end remediation stack. That company is the cybersecurity startup Cogent.